`anthropic.NewClient()` constructs an Anthropic Go SDK client, and the client can obtain its OpenTelemetry tracer provider, the object that creates spans, by either of two routes. Called with no arguments, it relies on a provider registered through the `otel` package:

```go
otel.SetTracerProvider(provider)
client := anthropic.NewClient()
```

Called with a client option, it receives the provider directly, for that one client:

```go
client := anthropic.NewClient(option.WithTracerProvider(provider))
```

A registered provider has to be in place before the first call that should be traced.